**`ANTHROPIC_BEDROCK_SERVICE_TIER`**

`ANTHROPIC_BEDROCK_SERVICE_TIER` is the environment variable that selects an Amazon Bedrock service tier for Claude Code. Service tiers trade off cost against latency, and the accepted values are `default`, `flex`, and `priority`. Availability of each tier varies by model and region. The variable affects Invoke API requests and has no effect on the Mantle endpoint or a Claude apps gateway.

Bash or Zsh:

```bash
export ANTHROPIC_BEDROCK_SERVICE_TIER=priority
```

PowerShell:

```powershell
$env:ANTHROPIC_BEDROCK_SERVICE_TIER = "priority"
```